Teammates of a developer tuning a Claude-powered school-timetable assistant open each round's folder to see what was edited. This round nothing was edited, because the score had stalled and the time went into sorting 18 leftover failures by cause. What should the folder hold?

In the `/claude-api hillclimb` workflow, a categorization round writes its bucket counts to `vN/change.md` in place of a content diff. Here that might be five artifact gaps (facts the model never had), six grader disagreements, three harness/infra failures, two structural and two variance. The accompanying message states how many of the remaining failures aren't artifact gaps, 13 of 18 in this example, and what each cluster needs. Work is then dispatched per bucket: content edits for the gaps, a grader fix, a harness repair, a reorganization, and more reps or a new target for variance, rather than one content round against everything.